Thousands of parent-teacher appointments sit in a queue, and Ravi, a school district's systems developer, has to turn them into Zoom meetings without losing any when the API struggles.

The Zoom plugin's distributed meeting fallback reference (`anthropics/knowledge-work-plugins`) offers a high-volume worker, `runCreateWorker(queue, deps, concurrency = 8)`. It loops, receiving batches of `concurrency` jobs and processing each batch in parallel with this logic:

```ts
if (!deps.breaker.canCall()) {
  await queue.retryLater(job, 30_000);
  return;
}

try {
  await deps.limiter.take();
  await deps.createMeeting(job);
  deps.breaker.recordSuccess();
  await queue.ack(job);
} catch (e: any) {
  deps.breaker.recordFailure();
  const delay = backoff(job.attempts, 500, 60_000);
  await queue.retryLater({ ...job, attempts: job.attempts + 1 }, delay);
}
```

If the circuit breaker, which blocks calls after repeated failures, is open, the job is requeued for 30 seconds later. Otherwise the worker takes a rate-limiter token, creates the meeting, records success and acknowledges the job. A failure is recorded on the breaker, and the job returns to the queue with `attempts + 1` after an exponential delay from `backoff(job.attempts, 500, 60_000)`.